# Three pairs compared in the Kubernetes Operations example skill

Kubernetes Operations, the example skill shown in the advanced plugin example of Anthropic's plugin-dev plugin, explains three Kubernetes choices as pairs.

## ConfigMap and Secret

| | ConfigMap | Secret |
|---|---|---|
| Holds | Non-sensitive configuration | Sensitive data |
| Examples | Feature flags, application config files, environment-specific settings | TLS certificates, database credentials, API keys and tokens |

Sensitive data comes with extra rules. The skill recommends external secret management, such as Vault or AWS Secrets Manager, for production. It also says to rotate secrets regularly, limit access to them with RBAC and never commit them to git.

## RollingUpdate and Recreate

RollingUpdate is the default strategy and replaces pods gradually, so the skill assigns it to standard deployments and minor updates. Its sample sets `maxSurge: 1` and `maxUnavailable: 0`. Recreate works in two stages, stopping all pods before creating new ones, and is meant for stateful apps that can't run multiple versions.

```yaml
strategy:
  type: Recreate
```

## livenessProbe and readinessProbe

The two health checks differ in their consequence. Liveness restarts unhealthy pods, whereas readiness removes unready pods from the service. Both samples use `httpGet` on port 8080, with different paths and timing.

| | `livenessProbe` | `readinessProbe` |
|---|---|---|
| Path | `/health` | `/ready` |
| `initialDelaySeconds` | 30 | 5 |
| `periodSeconds` | 10 | 5 |

In these samples, the readiness check has the shorter initial delay and the shorter period.